`v6.7.6.75900` is the version of the local Zoom macOS Meeting SDK package that was observed when one set of compatibility notes was written, and those notes took as their docs baseline whichever macOS Meeting SDK docs tree was current when it was crawled. They make up the macOS versioning and compatibility reference of the partner-built Zoom plugin for Claude, found in the anthropics/knowledge-work-plugins repository on GitHub.